Backslashes and quotation marks fill the math markup that an exam typesetting service receives through Claude's tool calls. When streamed input fails to parse, the service pastes it between two hand-typed quote characters, and the error message it sends back is itself malformed.

Under fine-grained tool streaming on the Claude API, unparseable input can be returned in a one-key JSON object, `{"INVALID_JSON": "<the unparseable input you received>"}`, serialized to a string and placed in the tool result's `content`. A JSON library should build it, because the library escapes quotes and other special characters correctly. In Python, where `raw_input` is the bad text and `tool_use_id` is the call's ID:

```python
result = {
    "type": "tool_result",
    "tool_use_id": tool_use_id,
    "is_error": True,
    "content": json.dumps({"INVALID_JSON": raw_input}),
}
```

A strict tool call whose block stays open gets no such result and is omitted from the next request.